Sometimes you don't want to wait for the next daily review of your agents' sessions. On a self-hosted Claude Managed Agents server, risk detection can be triggered on demand so that Claude looks for risky agent behavior immediately. Open the console on your server and click **Run check** to do so.